**Q: Radix Underwriting plugin for Claude: it's skills only, and the server connection isn't included, correct?**

A: No, the connection comes with it. The plugin's "What's included" list in the Claude marketplace starts with a connector named Radix Underwriting, which connects to `underwriting-mcp.radix.com`. The listing says that the plugin's skills are for the Radix Underwriting MCP (Model Context Protocol) server and that the server connection is bundled. The connector shares its name with the plugin, so "Radix Underwriting" can mean either the whole package or the connector inside it. Four skills are listed alongside that connector: `create-deal-from-docs`, `expense-benchmark`, `occupancy-forecast` and `rent-roll-compare`.